It is the last working day of the month, and a controller at a crypto fund needs one thorough check that the books hold together before she signs off. The report catalog of the tres-report-advisor skill, part of the TRES Finance plugin for Claude Code, points to the TRES Finance Ledger Reconciliation report (API type `RECONCILIATION_LEDGER`, in the Reconciliation Reports category). The catalog calls it the most comprehensive reconciliation, with 5 check layers.

She should not read every tab from the top. The catalog's advice is to open the Summary tab first and drill down into the other tabs only if checks fail. Had she wanted nothing more than a simple roll-forward, meaning a bridge from opening to closing balances, the catalog notes that the Asset Roll Forward report is the lighter choice.